Ten to twenty cards per session (10-20) is the default target when a law student asks for new flashcards without naming a count. The student does need to give a class name or topic, plus material to draw on: notes, a path to an outline, or the outline already recorded in the plugin's CLAUDE.md. Output lands in `~/.claude/plugins/config/claude-for-legal/law-student/flashcards/[subject]/cards.md`. This is how `--generate` works in the flashcards skill of the law-student plugin in anthropics/claude-for-legal.